Zingage added a shift overnight for an agency owner who had recently lost her Director of Operations, as Anthropic's case study on the Claude-powered home care platform recounts. A client called after hours needing help. Zingage answered, found a qualified caregiver, confirmed availability, and wrote the shift directly into the electronic medical record (EMR). The owner came in the next morning to a new overnight shift nobody on her team had added, with twelve new billable hours, and she had not been woken up.